**Q: Coming from other cloud platforms, I expected authorization to be attached to the service account itself. Is that how it works in the Claude API?**

The Claude API separates the two. A service account there is a pure identity, made up of a name and an organization. Authorization lives on whatever references the service account, and those references are federation rules, meaning workload identity federation rules. So when you want to know what has been authorized for an identity such as `ci-deploy-bot`, look at the federation rules that point to it. The identity itself is the `BetaServiceAccount` object, which you can fetch from the beta organization endpoint `GET /v1/organizations/service_accounts/{service_account_id}` using an OAuth access token with the `org:admin` scope (Admin API keys are not accepted).